**Q: How do I tell which items in a finished Claude batch actually worked?**

Read the `result` field. When you retrieve the output of a Message Batch (a group of Messages requests processed asynchronously by the Message Batches API), each request has one, and it reports one of four outcomes:

- `succeeded`
- `errored`
- `canceled`
- `expired`

A check for "success or error" misses half of the possibilities, so give `canceled` and `expired` their own branches too. Results marked `errored` include additional error information, which is where to look for the reason a request failed. The API reference describes that error response object.